**Reconnect** appears on the Google Drive connector's row in your connectors list (claude.ai/customize/connectors/yours) when Claude has lost access to your Google account. Select it and sign in again. If a reconnection error keeps coming back, select **Disconnect**, which signs Claude out of Google, and then connect Google Drive again from the Connectors directory.